The `/pre-meeting` skill in Anthropic's Claude for Financial Advisors plugin has Claude speak before its multi-source pull: it says what it will gather and why, so the wait doesn't look like a silent hang. In the same breath it names the data sources whose tools it looked for and didn't find, offering to connect each, because advisors don't notice a gap on their own. The offer never blocks the work. An unconnected custodian (source 3) and the research platform go unnamed in that line. A provider the advisor already said they don't have is not raised again, and no "connect this" language stays in the document.